**If I send a request with customer A's OAuth access token, could it end up billed to customer B?**

No. In Linked billing, the beta feature of Claude Platform OAuth, only your app's operator service account (a non-human account in your Claude organization) may bill linked customers. A customer's own OAuth access token is treated as that account, which is why a Claude API request carrying the token can bill a customer at all. Its reach is limited to the token's owner: a request with customer A's token can bill customer A and nobody else. Customer B can't be charged through it.